Two kinds of concern run through work with AI like Claude. One is whether the work is effective and efficient, and Claude Academy's AI Fluency Framework covers it mainly through Delegation, Description and Discernment. The other is whether the collaboration is ethical and safe, meaning responsible, transparent and accountable. A person asking that second kind of question is dealing with the competency that the framework calls Diligence.